`--renew-before=720h` is a flag for the `renew-cert` command of the MCP tunnel setup component on Claude Platform (research preview). With it, the command does nothing while the server certificate has more than 30 days of validity left, which makes it safe for a fixed schedule. In a Docker Compose deployment with programmatic access, it looks like this:

```bash
docker compose run --rm setup renew-cert --output=dir:/data --renew-before=720h
```